**We're mostly a Microsoft shop, with one team on Google Cloud. Does Claude Sonnet 5 force us onto Anthropic's own API?**

It doesn't. Microsoft Foundry offers Claude Sonnet 5, and your Google Cloud team has two options. The legacy model is available on seven platforms in total:

1. Claude API
2. Amazon Bedrock
3. Amazon Bedrock (bedrock-runtime)
4. Claude Models on Google Cloud (Google managed)
5. Claude Models on Google Cloud (Anthropic managed)
6. Microsoft Foundry
7. Claude Platform on AWS

On Microsoft Foundry and on both Google Cloud offerings, the model ID is `claude-sonnet-5`, identical to the ID on the Claude API.